Dana manages purchasing for a restaurant group and wants an agent to place supply orders online. Her developer has time to add one safeguard first, in case a web page tricks the agent into buying the wrong thing.

Anthropic's May 2026 article "Best practices for computer and browser use with Claude" points to human-in-the-loop confirmation, which means the agent pauses and requests the user's approval before acting. Anthropic calls it the single most effective mitigation against prompt injection, meaning malicious instructions planted in content the agent reads, regardless of classifier performance. Classifiers, the automatic checks that flag such attacks, are one layer of defense and not a complete solution.

The pause belongs before irreversible actions such as submitting forms, making purchases, sending messages or modifying data. In Dana's case, the developer has the agent stop and ask for her confirmation before each order is placed.